With two dozen drugs to look up, a competitive intelligence lead wants the work split up rather than done one compound after another. In its Research phase, the asset-comps skill from Anthropic's anthropics/life-sciences repository tells Claude to use a subagent tool for parallel research if one is available, and to spawn multiple subagents at once where the tooling allows.

Doing the same research alone is the fallback for when no such tool exists. In that case Claude writes the same markdown files that subagents would have written to `<workdir>/waypoints/`. The skill leaves the division of labor open: by category, by threat level, by data source, or however makes sense for the landscape. For the lead's list, one split might group the Level 1 rivals apart from the early-stage ones.